A `wrkspc_` ID in Usage and Cost Analytics API results may match none of the workspaces that a team remembers creating on Claude Platform. It can belong to the default workspace, whose usage and costs are reported under its own ID. Each organization has this workspace whether or not it creates others, and renaming, archiving and deleting are all unavailable for it.